A tool-use exchange with Claude over the non-beta path `client.messages()` involves blocks for tool use, blocks for tool results and often blocks of text. In the Claude API Java SDK the matching parameter classes are `ToolUseBlockParam`, `ToolResultBlockParam` and `TextBlockParam`, with `ContentBlockParam` beside them. None of them needs a special tool package or a beta import, since every one is declared in `com.anthropic.models.messages`, where the SDK keeps its non-beta request and response types.